# Field reference: what a line holds in the Claude Cookbooks latency results

In the latency optimization results of the Claude Cookbooks repository, `sweep.jsonl` and `baseline.jsonl` share one set of fields. `Sweep`, defined in `latency_stats.py`, reads the fields below from each line, and each line describes one task attempt.

**Round and setting**
- `round`
- The six Config fields: `model`, `effort`, `thinking`, `speed`, `loop` and `commentary`.
- `caching`, which is "on" in sweep.jsonl and "off" in baseline.jsonl. The notebook's Prompt caching section relies on it to compare the baseline with and without caching.

**The task**
- `task` is the task's id.
- `type` is its job.
- `level` is its level.
- `cluster` is the group of tasks that are redrawn together. When tasks are independent, it holds the task's own id.

**Result, time and tokens**
- `correct` and `secs`.
- The four token counts that `PRICE` prices: `input_tokens`, `cache_write`, `cache_read` and `output_tokens`.

**One entry per model call**
- `call_secs`, `call_first_token_secs` and `call_output_tokens`.
- `call_thinking_tokens`, the share of each call's output tokens spent on thinking.

**Additions in race.jsonl**

The file for the notebook's final run keeps every field of sweep.jsonl and adds two. `call_first_visible_secs` gives, for each model call, the seconds until its first text or tool call, measured directly. `first_cache_read` is the cache read of the first call. Seconds in race.jsonl come from the client that ran the loop, measured from the start of each request to its last event, so the network is included in them.